Finding the token cost and tool use costs for one Workspace in a given month means picking that Workspace, a model, and the month in the Claude Console. Choosing "All Workspaces" or "All Models" broadens the view. Each change is reflected in the chart and in both cost figures. These selectors belong to the Cost page at platform.claude.com/cost, which is visible to the Developer, Billing, and Admin roles.